**`dispatcher.retentionDays` and `CMA_SANDBOX_WORKSPACE_KEEP` during a rollback**

`dispatcher.retentionDays` (Kubernetes) and `CMA_SANDBOX_WORKSPACE_KEEP` (Docker Compose) set workspace retention in self-hosted Claude Managed Agents, and their usual value is noted during a database restore. In a rollback, the old release's files may omit it or carry an older one. Take it from the newer release's `.env`, or run this for each release of the sandbox chart:

```
helm get values <release> --namespace <namespace>
```

If what you find is a temporary `0`, left from a pause, rollback, or restore, note the value that preceded it. If you find nothing, note `0` unless you're sure nobody set a value.